**So our Claude eval's expected answers are a real patchwork. Contractors wrote some, a model drafted others that someone then checked, and a batch came straight out of a model. They're all in one column. Worth untangling?**

Yes. Find out where each piece of ground truth came from and record that provenance as a tag with one of three values: human-written, human-verified, or a model's outputs. For the third value, also name which model produced them.

The tag matters because of how reference-match scoring works. It compares a response with the expected answer, so references generated by a model bias the score toward the model that wrote them. With the tag in place, anyone reading the results can tell which scores might reflect imitation of a particular model instead of correctness.